The absence of an `anthropic_access` event says nothing about content that came from claude.ai seats on Claude for Enterprise, from Claude for Work, or from the Claude Console Playground. Human access by Anthropic staff to content from those three sources is not recorded that way. Subscribers to Claude Free, Pro, Max or Ultra are ineligible altogether, because those are consumer plans. All of these sit beyond the scope of Access Transparency, the Claude Platform feature that produces the event.